**The "All connectors" grant seeded onto existing roles (Claude Enterprise)**

The "All connectors" grant at "Always allow" is what every existing custom role receives when Anthropic enables connector permissions for a Claude Enterprise organization. "Always allow" is the most permissive grant, so at enablement the organization-wide tool policy alone determines each member's effective ceiling. Members neither gain nor lose access at that moment. The admin's first configuration pass on the Connectors tab narrows access from this baseline.